A two-person team is about to release a macOS screenwriting tool that asks Claude for dialogue suggestions. Their prototype has a secret pasted into the Swift code, and they want to know how else software can identify itself to Anthropic before strangers download it.

Claude Platform's authentication options include CLI sign-in, Workload Identity Federation, App Attest, and API keys. App Attest is the one made for iOS and macOS apps calling the Claude API directly from the device: genuine installations get short-lived tokens, and the app ships no API key.

The team registers an app integration in the Claude Console and passes its client ID to `.appAttest(clientID:)` in the Claude for Foundation Models Swift package, a beta requiring the OS 27 betas. Requests must go to `api.anthropic.com`, and hardware without a Secure Enclave cannot attest. An API key is the option for development in the Simulator, which cannot perform App Attest.